**How to Request a Diagram with the Coteach Plugin**

Coteach, a plugin found in the Claude marketplace, is built to help K-12 math educators make diagrams that are ready for the classroom. The work happens directly in Claude. These steps cover the path from finding the plugin to receiving diagrams.

1. **Find the listing.** The Coteach page is at https://claude.com/marketplace/plugins/coteach. It carries an "Add to Claude" link, which opens in a new tab.

2. **Note the tool.** Under the heading "Tools," the listing names a single entry, `CreateDiagrams`. The name is written as one word with a capital C and a capital D, and no other tool appears beside it.

3. **Describe the visual.** The request is a plain-language description of the picture that the educator needs. The listing's own instruction is: "Describe the visual you need in plain language." An illustrative request might be, "I need a number line from 0 to 10 for my class."

4. **Receive the diagrams.** From the description, Coteach generates up to four separate math diagrams. The number four is a maximum, and the diagrams are distinct from one another.

In short, the input to Coteach is an everyday description of a math visual, the output is at most four separate diagrams, and the one tool named on its Claude marketplace listing is `CreateDiagrams`.